**What is `output_config` in Claude Code requests?**

*Q: Requests from Claude Code contain an `output_config` object, and our gateway's upstream rejects it. What's in there, and what should the gateway do with it?*

Three kinds of settings ride in `output_config`: effort, the structured-output format, and the task budget. Each of them has a beta header of its own. If that pairing breaks, you'll see a `400` that names `output_config` on Amazon Bedrock and Google Cloud's Agent Platform (formerly Vertex AI) upstreams, and the message is frequently `Extra inputs are not permitted`. On the gateway side, the correction is to send the field onward along with its headers, never one without the other.